Getting text back where a document was expected is normal for certain uploads. When claude.ai kept only the extracted text of a chat attachment, the original file is not available through Anthropic's Compliance API. This affects some, not all, PDF, Word, and PowerPoint uploads. In these cases the extracted text is what comes back from the file content endpoint.